**Q: What actually determines how much Claude reasons once I've set `thinking: {type: "adaptive"}`?**

That setting enables adaptive thinking, where Claude determines how much reasoning a request needs. Two things push the amount up: a higher effort level and a more complex query. An easier query can get a direct answer with no thinking first.

The model matters as well, because how often Claude answers directly varies from one model to another. At `high` effort and above, for example, Claude Fable 5.2 and Claude Mythos 5.2 think before almost every reply. If you've observed a skip rate on one model, don't expect it to carry over to a different one.